**Does the initiating-coverage skill really measure its report against a million-dollar decision?**

Yes, that is the quality bar on which its Task 5 (Report Assembly) workflow ends. Task 5 is the step that assembles the final equity research report, and the skill is part of the equity-research plugin in Anthropic's financial-services GitHub repository. The closing line tells Claude to deliver institutional-quality research "worthy of a $1M+ investment decision." The phrase sets a standard for the quality of Claude's work. According to the repository's README, nothing in the repository constitutes investment advice, its agents do not make investment recommendations, and every output is staged for human sign-off.